The Resend connector, Resend's MCP server in the Claude marketplace, manages sender domains. It can create, list, get, update, remove and verify them. For configuration, it covers tracking, TLS, and sending/receiving capabilities. Domain claims are handled too, with the connector able to create and verify them. Two of the tools named in its listing for this area are `create-domain` and `create-domain-claim`.